**Q: I assume that if the math-proof `siege` skill can't close a step, it's supposed to flag the hole in `proof.md` instead of smoothing over it. Is that right?**

Yes. The `siege` skill of the math-proof Claude Code plugin gives that instruction twice to its judge, the sub-agent that writes the proof document after the rounds. The DRAFT BRIEF, which governs the first write-up of `proof.md`, asks for an honest statement of anything that remains a gap. The REFINE BRIEF, which governs the later revision steps, tells the judge again to be honest about what remains a gap. Both briefs give the same principle in the same words: "a clearly-marked gap is worth more than a papered-over one."